**Q: Is there a ready-made add-on for Claude Code that handles commits and PRs? I'd rather not build my own.**

Yes, the `commit-commands` plugin covers that. It is listed in Anthropic's official plugin marketplace, `claude-plugins-official`, and it gives Claude Code commands for committing, pushing, and opening pull requests.

In a terminal session on Claude Code v2.1.339 or later, this line installs it at user scope (for you, in every project on the machine) with no confirmation step:

```text
/plugin install commit-commands@claude-plugins-official
```

Once the plugin is active, type `/` and look for entries under its name. A plugin's skills appear as `/<plugin>:<skill>`, so you should see `/commit-commands:commit`.